**Git sources: the repository is the place to edit**

`github`, `gitlab` and `public_git` are marketplace sources in Claude Enterprise. A marketplace is a container of plugins, and with any of these three sources its plugins are synchronized from a Git repository that the marketplace's owner connected. Such a marketplace accepts no uploads at all, and the Plugins API cannot delete the plugins in it, since the following synchronization would reverse either action. Changing a plugin or removing it is done by editing the connected repository.